**Since `claude -p` waits for background jobs, it waits for background MCP calls too, right?**

No. A non-interactive Claude Code run waits for things like background commands and subagents, but not for MCP work in the background. What happens depends on the kind of work:

- **MCP tasks**: on a remote server, the job keeps going after the run ends. To follow it again, resume that session, and not as a one-shot `claude -p "<prompt>"` run.
- **MCP calls moved by automatic backgrounding**: the result of the call is lost.